An attorney's yes is needed, through the consequential-action gate, before anyone treats as reliable a prospective-style analysis of a worker engagement that is already running. Each output in that session also opens with a warning: it offers no remediation plan, leaves existing back-pay, penalty and payroll-tax exposure unscoped, and cannot replace a reclassification-risk assessment. These safeguards apply after a user says "proceed anyway" in worker-classification, a skill of the employment-legal plugin in Anthropic's claude-for-legal repository, and the warning is headed "SCOPE MISMATCH — OUT-OF-SCOPE USE".